**Q: I'm happy to run the tools on my own machine, but I'd rather not design the schemas. What ready-made ones does Anthropic define for the Claude API, and are they stuck behind beta headers?**

You're describing client tools: Anthropic defines the schema and your application executes the calls. These types need no beta header:

- Memory: `memory_20250818`
- Bash: `bash_20250124`
- Text editor: `text_editor_20250728` (Claude 4 and later models) or `text_editor_20250124` (earlier models)
- Computer use: `computer_toolset_20260801`
- Browser use: `browser_toolset_20260801`
- Wait: `wait_20261101`, which is part of async tools

The earlier computer use versions, `computer_20251124` and `computer_20250124`, are the exception, since each still has its own beta header. Model support varies by tool and version.